Three attempts is the most that a retryable Claude API call gets by default from the beta Anthropic Rust SDK: the original request plus two retries. A `client.messages().create()` call that meets a 409 Conflict qualifies, as does one that hits a 408, a 429, a 5xx status, a timeout or a connection error. Duplicates are a risk for certain create methods, so those are resent only on a 429 or a failure to connect. That exception applies, for example, to `client.messages().batches().create()`.